**`the server does not offer the upgrade`**

When this text appears in the log of a self-hosted Claude Managed Agents server, or in `check-mail` output, the mail server at the configured port isn't offering STARTTLS, the step that upgrades a mail connection to TLS. The fix is to use a mail server, or a port, that does offer STARTTLS. Restart the Managed Agents server afterward so that risk detection email uses the corrected settings.